Model inference, session streaming, the runner control plane, feature flags, product analytics, commit signing and JWKS key fetches all share one destination in Claude Code self-hosted environments (Team and Enterprise plans, public beta). Anthropic-managed git uses the same destination on a runner started with `--use-anthropic-git-proxy`. An operator whose runners have no self-hosted Agent Proxy in front of them must therefore allow port 443 to that host, with HTTPS in general and WSS for the managed git traffic. The host is `api.anthropic.com`.